**My platform needs its own build of `rg`. How do I make Claude Code's sandbox use mine?**

Set `sandbox.ripgrep`, which points the sandbox at a ripgrep binary you choose instead of the one Claude Code uses. The value is an object: `command` holds the path to the binary, and the optional `args` is an array of arguments to prepend.

```json
{
  "sandbox": {
    "ripgrep": {
      "command": "/usr/local/bin/rg"
    }
  }
}
```

Its scope is user or managed, so it belongs in `~/.claude/settings.json` or in the managed settings your organization deploys. If you leave it out, the sandbox shares whichever ripgrep binary Claude Code itself runs.